**Checking model output for correctness with a rubric**

When text produced by a large language model needs a correctness decision, another model can supply it. The inputs are the text under review and a detailed rubric that states the evaluation criteria, along with a request to measure one against the other. The model doing the grading in this approach is Claude. Anthropic's documentation laid out the technique in the version that formed the knowledge base for the Claude Cookbook's retrieval augmented generation guide of July 2, 2024.